Claude Code configured for Microsoft Foundry can fail to load credentials with the message `ChainedTokenCredential authentication failed`, most likely because the Azure CLI isn't authenticated in the current shell. There are two alternative routes out. One is an API key: check that the environment variable `ANTHROPIC_FOUNDRY_API_KEY` has been set. The other lets the default credential chain locate your account through an Azure CLI sign-in, which you perform by running `az login`.